**Reading a security control that is rated `failed`**

A control with the `rating` `failed` in the Claude Compliance API security posture results has one of two reasons behind it. If an automatic control is set more loosely than recommended, the check gives the `status` `review`. If an automatic or manual control falls short of the recommendation, or an attestation that the response does not show causes the result, the `status` is `failed`. An attestation whose end date has come is a separate matter: that appears as `review_due` in `attestation.state`, and it is unrelated to the `review` status.